MCP (Model Context Protocol) is an open protocol with support across a wide range of clients and servers. AI assistants that support it include Claude and ChatGPT. Development tools that support it include Visual Studio Code, Cursor and MCPJam, and many other products do as well. Because of this breadth, it is easy to build once and integrate everywhere.